Keeping a ban or restriction confined to one end customer, rather than having it cover your entire organization, depends on Anthropic being able to see whose requests are whose. Your own Claude API calls, customer A's calls and customer B's calls need to be separable. Claude Platform handles this with user profiles: you create one per end customer and send its ID with each request you make on that customer's behalf, which lets a safety enforcement action target that one user profile.